Devin has just received a new ARM64 Windows laptop. His Python bug-fixing agent ran fine on his old machine after a single install command, but here the same command finishes and the agent has no Claude Code program to work with.

The cause lies in how pip delivered the Python Claude Agent SDK. The SDK normally bundles a native Claude Code binary, but pip sometimes installs the package's source distribution instead of a platform wheel, the build made for a specific platform. ARM64 Windows is one example. In that case this command brings no binary with it:

```powershell
pip install claude-agent-sdk
```

The fix is to install Claude Code natively on the laptop. The Python SDK then finds it on the `PATH`. The same remedy applies on any other machine where pip ends up installing the source distribution.